During a planning call at a language-tutoring platform, someone says "the PDF one" and three people type three different names into search. The team's instruction sets for Claude include `testing-code`, `pdf-processing` and `analyze-spreadsheets`, each named by whoever created it.

Taken singly, those are fine Agent Skill names: a gerund (verb + -ing), a noun phrase and an action-oriented name. The trouble is the mixture, because inconsistent patterns within one Skill collection should be avoided. Settling on the suggested gerund form yields `testing-code`, `processing-pdfs` and `analyzing-spreadsheets`.

A single pattern pays off in four ways. Skills become easier to reference in documentation and conversations like that call. Their purpose is easier to understand from the name. Organizing and searching through many Skills gets simpler. The library also stays professional and cohesive. Each rename changes the `name` field in that Skill's `SKILL.md`.